# Worked example: the Anthropic Computer Use Demo on Vertex

A developer wants to run the Anthropic Computer Use Demo, the containerized desktop-control project in anthropics/claude-quickstarts, against Claude on Vertex. She has Google Cloud credentials with appropriate permissions to use Claude on Vertex, which this route requires. Her full command sequence follows the demo's README:

```bash
docker build . -t computer-use-demo
gcloud auth application-default login
export VERTEX_REGION=%your_vertex_region%
export VERTEX_PROJECT_ID=%your_vertex_project_id%
docker run \
    -e API_PROVIDER=vertex \
    -e CLOUD_ML_REGION=$VERTEX_REGION \
    -e ANTHROPIC_VERTEX_PROJECT_ID=$VERTEX_PROJECT_ID \
    -v $HOME/.config/gcloud/application_default_credentials.json:/home/computeruse/.config/gcloud/application_default_credentials.json \
    -p 5900:5900 \
    -p 8501:8501 \
    -p 6080:6080 \
    -p 8080:8080 \
    -it computer-use-demo
```

The first line builds the image locally and tags it `computer-use-demo`, the name that the last line runs. The `gcloud` login is part of authenticating with Google Cloud Application Default Credentials, and the `-v` flag mounts `application_default_credentials.json` at the matching path under `/home/computeruse`.

Three variables go into the container. `API_PROVIDER=vertex` chooses the provider; the same variable takes `bedrock` when the demo runs on Bedrock with AWS credentials. `CLOUD_ML_REGION` receives her Vertex region, and `ANTHROPIC_VERTEX_PROJECT_ID` receives her project ID. The shell names she exports, `VERTEX_REGION` and `VERTEX_PROJECT_ID`, differ from the names set inside the container.

Had she wanted to use some other credential file, she could have set `GOOGLE_APPLICATION_CREDENTIALS`, which allows an arbitrary one.

After the container starts, she opens http://localhost:8080 and sees the agent chat and the desktop view in one interface. She could also use http://localhost:8501 for the Streamlit app alone, http://localhost:6080/vnc.html for the desktop alone, or `vnc://localhost:5900` from a VNC client.